**Porting note: moving a resource-lookup step out of Python (Claude Managed Agents, beta)**

An operations script written in Python looks up the ID of a GitHub repository mounted in a Claude Managed Agents session. The team plans to rebuild it in another language and needs to know what carries over. The original step is:

```python
listed = client.beta.sessions.resources.list(session.id)
repo_resource_id = listed.data[0].id
print(repo_resource_id)  # "sesrsc_01ABC..."
```

The first line lists the session's resources. The second reads the ID of the first entry in `data`, a string in the style of `sesrsc_01ABC...`. Any later update to that repository resource needs this ID.

**What stays the same.** Each SDK method below corresponds to the REST request `GET /v1/sessions/{session_id}/resources`. Managed Agents is in beta and requires the `managed-agents-2026-04-01` beta header.

**What changes.** The spelling of the method depends on the target:

- In TypeScript or Ruby, the path matches Python: `client.beta.sessions.resources.list()`.
- In Go or C#, the names are capitalized: `client.Beta.Sessions.Resources.List()`. The field to read becomes `ID`.
- In Java or Rust, each level is a method call: `client.beta().sessions().resources().list()`.
- In PHP, the chain uses arrows: `$client->beta->sessions->resources->list()`.
- In a shell, the equivalent command is `ant beta:sessions:resources list`.

**What can be dropped.** Listing is one of two ways to obtain the ID. The session creation response also returns an `id` for each resource. If the rebuilt service is the one that creates sessions, it can save that value at creation time and skip the lookup. If it only receives a session ID from elsewhere, it keeps the list call.